**Q: I'm filling in a feature table for our wiki. Under "zero data retention" for Claude Managed Agents, do I write yes or no?**

Write "no, with one exception." Claude Managed Agents, Anthropic's beta feature for autonomous agents, is not eligible for zero data retention (ZDR). The reason lies in how sessions work. A session is a running agent instance, and it is a stateful resource, so its transcript persists until you delete it.

The exception deserves its own footnote in your table: self-hosted Managed Agents under Legacy ZDR is eligible. Both conditions belong in that footnote, self-hosted and Legacy ZDR, because the exception is defined by the two together. Every other Managed Agents setup falls under the "not eligible" answer.